Two lawyers compare notes on the same tool. One, working in-house, has never been asked which file a request belongs to. The other is asked "Which matter is this for?" and wants to know why.

The difference is a setting read by the use-case-triage skill in Anthropic's ai-governance-legal plugin (claude-for-legal repository). The skill checks `## Matter workspaces` in the practice-level CLAUDE.md. If `Enabled` is `✗`, the default for in-house users, it uses practice-level context and the matter machinery stays invisible.

If workspaces are enabled and no matter is active, the skill tells Claude to ask. The second lawyer can either say `practice-level` or select a matter by its slug, the short name used for its folder:

```
/ai-governance-legal:matter-workspace switch <slug>
```